**Which Perspective AI connector tools start with `perspective_`?**

The Perspective AI connector for Claude, which runs AI-moderated customer interviews, lists nine tools with that prefix:

- `perspective_create`
- `perspective_get`
- `perspective_get_stats`
- `perspective_get_conversation`
- `perspective_get_conversations`
- `perspective_get_embed_options`
- `perspective_get_preview_link`
- `perspective_import_conversation`
- `perspective_await_job`

Note that `perspective_get_conversation` (singular) and `perspective_get_conversations` (plural) are two separate tools. These nine are only part of the connector's toolset; its marketplace listing also shows tools under other prefixes, such as `automation_`, `conversations_`, `participant_` and `agent_template_`.